# Why the Model Context Protocol Adopted Formal Governance

The Model Context Protocol (MCP) project received its formal governance model through SEP-932, a proposal created on 2025-07-08. SEP stands for Specification Enhancement Proposal. SEP-932 defined the project's organizational structure, its decision-making processes and its contribution guidelines, and it introduced the SEP process itself as the way to manage changes to the protocol.

## The problem it addressed

As MCP grew in adoption and complexity, SEP-932 argued, the informal way of deciding things fell short in four respects:

1. **Transparency.** Community members could not see clearly how decisions were reached.
2. **Participation pathways.** Contributors had no defined way to influence the project's direction.
3. **Accountability.** No formal structure existed for settling disputes or contentious issues.
4. **Scalability.** Ad-hoc processes could not keep up with a larger community and greater technical complexity.

The proposal warned that leaving these gaps open risked a fragmented ecosystem, unclear or inconsistent technical decisions, weaker community trust and participation, and an inability to manage contributions at scale.

## The structure it chose

Drawing inspiration from successful open source projects such as Python, PyTorch and Rust, SEP-932 laid out a hierarchy of four levels: Contributors → Maintainers → Core Maintainers → Lead Maintainers. The stated reason for this shape was that it was effectively how project decisions were already being made. The proposal also expected governance to keep evolving in the best interest of the project.

SEP-932 has Final status and is preserved as a historical record, so it describes the design as accepted and does not show changes made after finalization. The current MCP specification and its changelog are the authority on requirements.